The `k12-lesson-differentiation` skill, one of the agent skills included with Claude for Teachers, treats the Learning Commons Knowledge Graph as mandatory whenever its connector is connected. The Knowledge Graph supplies academic standards and the progressions beneath them. The skill's instructions tell Claude to make the Knowledge Graph calls before drafting, and they state the rule directly: "Calling the KG when connected is mandatory; not calling it is a critical failure." The obligation applies only when the connector is connected.